Dry cleaners use a small app that writes pickup reminders, each shop paying through its own Claude organization. The developer is designing what should happen when a shop's credential is turned away, and the first sketch is an email asking the owner to approve the app all over again.

That step belongs last. Under linked billing (beta on Claude Platform), a 401 `authentication_error` on a customer's access token means the token expired, was replaced by a refresh, or was revoked. The handler should go in this order:

1. Resend with the shop's newest access token.
2. If that isn't enough, refresh the OAuth tokens.
3. Link the shop again only if its user profile shows as **Unlinked**, the app holds no refresh token for it, or the refresh returns `invalid_grant`.

The word "revoked" in `error.message` isn't a reason by itself, because a refresh also revokes the earlier token.